**When is relinking really unavoidable after `invalid_grant`?**

With Linked billing on Claude Platform OAuth (a Beta Service), link the customer again when the `invalid_grant` came from one of these:

- The refresh token expired.
- The refresh token was already used.
- The connection ended. A connection is the record that ties the customer's Claude organization to one of your user profiles.
- The workspace was archived.

The response from `auth.claude.com` doesn't say which cause applies, so you get there by elimination. Stop refreshing the customer, then check first whether their organization is suspended (the token works again afterward, so keep it and don't unlink) and whether all customers failed at once, which points to something on your side.